**I have a worker on GCE that runs all day against the Claude API with federated auth, plus a long bash job. Will they die when the tokens run out? Do I need my own refresh logic?**

It depends on which one. Google identity tokens last roughly 1 hour. If the worker uses an Anthropic SDK configured with a token provider (a function returning a fresh identity token, such as `identity_token_provider` in Python), no extra logic is needed. The SDK calls the provider again and redoes the Workload Identity Federation exchange before expiry.

The bash job has to look after itself. When a shell script outlives the access token's `expires_in`, which is measured in seconds, refresh on a timer and repeat the exchange at `POST /v1/oauth/token`.